**Any way to make running evals across several Claude models cheaper?**

Send the eval through the Batch API. It processes requests asynchronously and runs the same Claude models at half the price on input and output tokens. An eval, meaning a set of cases that you run every model on and score against expected answers, suits this well because nobody waits on its answers.

One warning applies when you move on to comparing costs: don't mix batch rates and standard rates in one comparison. Work out every model's cost at batch rates, or every model's cost at standard rates. Claude's pricing page has the rates that apply today.